A developer building a gardening advisor wants Claude to recall each user's plants from week to week. Old notes about last year's beds become clutter, so the developer wants to clear them each winter and asks who decides how long they stay.

With the memory tool on Claude Platform, the developer decides. Memory storage is client-side: Claude requests file operations under `/memories`, and the application performs them on its own storage. Retention of those files is therefore under the developer's control, and a winter cleanup is a job that the application runs on its own store.

The memory tool is also eligible for zero data retention (ZDR), with the condition that restrictions apply to Covered Models. It is a stable feature, available on all Claude 4 and later models, and enabled by adding `{"type": "memory_20250818", "name": "memory"}` to the request's `tools`.